How much can be packed into the address and credentials that accompany exported traces? A developer of a drone-survey reporting tool needs to know, because his monitoring gateway routes traffic by several bulky header values.

He is configuring an OpenTelemetry destination, the setting that tells the Claude API which OTLP endpoint receives its spans and how to authenticate there. Each destination has these limits:

| Item | Limit |
| --- | --- |
| Endpoint URL | 2,048 characters |
| Request headers | 20 |
| One header name | 128 bytes |
| One header value | 4,096 bytes |
| All names and values together | 16,384 bytes |

The combined limit can be reached before the others. Five values of 4,000 bytes each satisfy the per-value limit and the header count, but they total 20,000 bytes, which exceeds 16,384. He has to shorten or drop values until names plus values fit.